**After we connect our S3 bucket to Enterprise Frontier Safeguards, do we just have to take Anthropic's word about when it uses our roles?**

You get your own record. With customer-owned storage on Amazon S3 in Enterprise Frontier Safeguards (EFS, in beta), Anthropic's access to the bucket comes from roles that you create in your own cloud account. Your account's logs record each time Anthropic assumes one of those roles, and AWS CloudTrail is where those calls appear. Because the logs belong to your account, checking them is a matter of looking in your own CloudTrail. This role-assumption logging describes the Amazon S3 setup. On Google Cloud Storage, Anthropic's access comes from grants to Anthropic's accounts.